# Questions and answers for security vendors: Claude Enterprise inference hooks

**What need is inference hooks meant to meet?**
Anthropic says security teams require an inspection point under their own control on every channel through which employees can move sensitive data. Before inference hooks launched on August 5, 2026, the only native inline enforcement was Claude Code's client-side hooks. Inference hooks is Anthropic's inline data loss prevention (DLP) feature for Claude Enterprise, and it launched in beta.

**Can a vendor integrate with it?**
Yes. The feature is built on a webhook-based protocol with a documented schema, which lets a security vendor build an integration.

**How do customers connect to a vendor's product?**
With an integration in place, Claude Enterprise customers can point their organization at the vendor's platform.

**What traffic goes to the security server?**
After an organization enables inference hooks, each inference request is routed to a security server through a signed WebSocket connection.

**Does a customer need a new server?**
An existing one can serve. Because the protocol is open and its schema is published, an organization can extend its current DLP program to Claude by using the server that its other tools already report to. The options Anthropic lists include Netskope, Palo Alto Networks, Proofpoint, Zscaler and an AI security server that the organization built in-house.